People running Sonnet 4.6 or Opus 4.6 through a Claude apps gateway, Foundry, Vertex AI or Bedrock got a new mode to select when Claude Desktop v6.28899.2 shipped on 2026-11-19 for third-party (3P) deployments. They had to pick it themselves, as it was not the default for those models. Code offered it, and Cowork did where `autoModeEnabled` was `true`; a value of `false` removes it for all models. The new option was Auto mode.